**The safest way to grant site permission in Claude in Chrome**

Reviewing and approving each step individually is the safest way to use the Claude in Chrome extension, offered on Pro, Max, Ultra, Team, and Enterprise plans. With a one-time grant, Claude performs just the action you approved and then comes back with a new request before its next action on the same site. When Claude asks for permission on a website, the choice that gives this single-use grant is "Allow this action."